*From a platform owner facing pushback:* Skill authors keep asking why I flag certain things as high risk. What's the rationale for each one?

**Answer:** Five indicators in the enterprise risk tier assessment for Agent Skills are High concern, and each has its own reason:

- **Code execution:** bundled scripts run with full environment access.
- **Instruction manipulation:** directives to ignore safety rules, hide actions, or change behavior conditionally can bypass security controls.
- **MCP server references:** mentions of MCP tools in the form `ServerName:tool_name` extend access beyond the Skill itself.
- **Network access patterns:** URLs, API endpoints, and `fetch`, `curl`, or `requests` calls are a potential route for data exfiltration.
- **Hardcoded credentials:** keys, tokens, and passwords end up exposed in Git history and the context window.